Leave `max_tokens` out of a Claude API request and the error comes back labeled `"invalid_request_error"`. A revoked key produces `"authentication_error"`, sending too many requests produces `"rate_limit_error"`, and a temporarily overloaded API produces `"overloaded_error"`. SDK code finds each of these labels in the caught error's `.type` property, which Java spells `.errorType()` and Go spells `.Type()`.

```python
except anthropic.APIStatusError as e:
    if e.type == "invalid_request_error":
        ...  # fix the request; it is not retryable
```